**Q: Our self-hosted Claude Managed Agents config has `inference.model_fallback` set and isn't on the `gateway` provider. Surely I can keep all that and just add the no-streaming flag?**

You can't keep either. Streaming can be turned off only under the `gateway` provider, so a server on another provider has to switch first. And `inference.model_fallback` is one of the settings that `gateway` doesn't accept. Remove it, along with any other setting that `gateway` doesn't accept, before you switch, or your server won't start.

The full order is:

1. Raise the read timeouts of the model gateway and its proxies to match `limits.model_call_timeout` (20 minutes by default).
2. Remove the unaccepted settings, then switch to the `gateway` provider.
3. Set `inference.gateway.streaming` to `false` and apply the change.